**Returning to the original model after a safety flag**

A Claude Code session that changed models because safety classifiers flagged a request stays on the new model for the messages that follow. To go back, the user runs `/model`. The sign of the switch in the main conversation is a transcript notice, which accompanies the re-run of the flagged request on the model assigned to its refusal category. This sequence is automatic model fallback.